Tomás has spent years validating web form data, and he recently joined a team that is connecting internal functions to Claude. Looking at his sprint ticket, he set aside several days to learn what he assumed was a special AI-only language for describing function arguments.

He already knows the format. Claude tool definitions describe their arguments with JSON Schema, which was not created for AI or for tool calling. It is a widely used data validation specification that has been around for years. The AI community picked it up because it offers a convenient way to describe function parameters and to validate data.

In a Claude tool specification, the JSON Schema goes in the `input_schema` field, next to the tool's `name` and `description`. Tomás can write it in the standard format he has used before, with keys such as `"type"`, `"properties"` and `"required"`.